The test read came back `200`, and a developer at a solar-installation firm now has quote-building agents offline in three Kubernetes environments. She is preparing an upgrade of self-hosted Claude Managed Agents from 0.16.0, the dispatcher that manages sandboxes is stopped, and the new server address is verified. What remains is bringing everything back.

Any dispatcher settings go into the sandbox values files of both releases, old and new. She applies them with the chart of the release that is currently running and resolves any `.spec.replicas` conflict. Once they have applied, she starts the dispatcher in each environment:

```bash
kubectl -n cma scale deployment cma-dispatcher --replicas=1
```

From one environment to the next, only the namespace after `-n` changes. Her own workers and the firm's clients are started again last.